**Q: I run paid campaigns for a few clients. With the Windsor.ai plugin for Claude, do I have to ask about one platform at a time?**

No. The Windsor.ai listing in the Claude marketplace says a single question can cover several platforms. Its example is one question that compares Meta Ads and Google Ads spend with GA4 (Google Analytics 4) sessions and Shopify or HubSpot revenue. The listing describes the plugin as suited to cross-channel reports, SEO, social media, PPC (pay-per-click advertising), CRM and ecommerce. It also says the plugin works across one ad account or several, which applies to someone handling multiple clients' accounts.